A contractor polishing a remote classroom app wants the caption panel and the language picker to react when captions are switched on or off or the teacher, as host, changes the rules. He is about to unpack an object from each notification and wants to check what actually arrives.

Three transcription events in the Zoom Video SDK for Web carry a Boolean payload, a plain true or false value. The Zoom plugin's live transcription guide in Anthropic's knowledge-work-plugins repository lists them: `caption-enable` fires when captions are enabled or disabled, `caption-language-lock` concerns the language being locked by the host, and `caption-host-disable` fires when the host disabled captions. The handler tests the value directly, with nothing to unpack. Here the show and hide functions are the app's own:

```javascript
client.on('caption-enable', (isEnabled) => {
  if (isEnabled) {
    showCaptionUI();
  } else {
    hideCaptionUI();
  }
});
```